The product manager of an online language school has a wish list for live classes: save each class, broadcast open lessons on YouTube, split students into small groups, show captions, and let teachers draw. Her developers build on Linux, and she needs to check the list against what their library offers.

The Zoom plugin's `video-sdk/linux` skill, in Anthropic's knowledge-work-plugins repository, lists what the Zoom Video SDK for Linux provides besides joining and leaving sessions. Cloud recording saves sessions to Zoom cloud. Live streaming sends them to RTMP endpoints such as YouTube. Subsessions provide breakout room support, which fits the small groups. Live transcription gives real-time speech-to-text. For drawing there are collaborative whiteboard features and annotations on screen shares. The SDK also includes in-session chat messaging and command channels.